**Tool results and tool confirmations that miss their thread**

A tool result and a tool confirmation fail differently when they come too late for a workflow run's thread in Claude Managed Agents (beta). A workflow run is one execution of an agent-written multi-agent program. Once the server has archived the thread, a tool result has no effect and can return 400. Respond by finding the call's thread in the thread list, and drop the result if the status is `terminated`. A late tool confirmation returns 200, and that status doesn't mean the tool ran.